**Why scrap is never priced two ways**

"$5,465 if singles, $65,584 if boxes of 12" offers two guesses, and the larger one is the one that gets repeated. Such a pair is tempting when scrap is logged in one unit, like `box12`, while standard cost is held per `each`. The morning report gives neither number and performs no conversion. It keeps the quantity in its recorded unit, names the conflict and fills the dollar cell with "unpriced — unit conflict." In the Claude for Manufacturing plugin, `data-consolidate` follows this rule when joining data, and `daily-production-report` follows it when pricing losses.